Nadia has started following MCP's transport discussions. Her proposal sits low in the queue, a colleague's was closed, and she would like to become a formal member. She wants to know who makes each of these calls.

In the MCP Transports Working Group, the WG Leads act autonomously on meeting logistics and scheduling and on proposal prioritization within the group, so her queue position is their decision. They also triage and close in-scope SEPs, the proposals presented to Core Maintainers, autonomously but with documented rationale, so a closed SEP should come with recorded reasons. The charter names Kurtis Van Gent and Shaun Smith as the current Leads.

Two decisions sit elsewhere. Technical design within scope is settled by WG consensus, and approval of a new WG Member comes from WG Member sponsors, which is the route Nadia needs for membership.